**What `/eval-builder` reports after a rule change**

`/eval-builder`, Claude Code's public beta command for testing `/code-review` against past pull requests, gives two pieces of feedback when you rerun an eval after adding a rule to `REVIEW.md`. Claude shows whether the scores changed by `more than chance`, and it recommends whether to keep the rule. The scores describe the `/code-review` command only. The Code Review service that comments on GitHub pull requests runs its own review, so its results can differ.